A ticketing company for live events reaches Claude through Amazon Bedrock and streams replies into its customer chat. A new developer asks whether the logic for answers that are declined midstream is relevant on this platform, or only when calling Anthropic directly.

It is relevant. On Amazon Bedrock and on Amazon Bedrock (bedrock-runtime), streaming refusals have status Available in the Messages API for all models, and they are always on. A safety classifier can stop a response while it streams. The stream then ends with `stop_reason` `"refusal"`, and `stop_details` arrives on the `message_delta` event. The chat should swap the partial text for a message and drop the declined turn from the history.

Managed Agents isn't listed for streaming refusals on either Bedrock platform. That listing, with status Beta, appears for the Claude API and Claude Platform on AWS.